Writing a Claude Code prompt or custom response in your default text editor starts with either `Ctrl+G` or the readline-native `Ctrl+X Ctrl+E`. If you want Claude's previous reply visible while you write, have it placed above your prompt as `#`-commented context by turning on **Show last response in external editor** in `/config`. There is no need to delete those comment lines by hand, because the block is removed by Claude Code on save.